A user who needs a long list or source universe, whether of companies, targets, peers, competitors, buyers, acquirers, investors or M&A/deal transactions, may want it found, built, generated, sourced, mapped or imported. Requests of that kind fall to one skill of the Grasp plugin in the Claude marketplace, and its name is creating-tables.